**Q: I noticed some Zoom Rooms endpoints only have an admin scope. Am I right that the location endpoints all come in both admin and master flavors?**

That's correct. In the Zoom plugin's granular OAuth scopes reference, `granular-scopes.md` in Anthropic's knowledge-work-plugins repository, each Zoom Rooms Location endpoint appears twice, once with a `zoom_rooms:` scope ending in `:admin` and once with the same scope ending in `:master`. This holds for adding, deleting and listing locations, changing the parent location, and reading or updating the location structure, settings and profile. "Get location settings", for instance, shows `zoom_rooms:read:location_settings:admin` and `zoom_rooms:read:location_settings:master`. The Zoom Rooms Tags endpoints are among those listed with `:admin` alone.